HTTP+SSE is the Model Context Protocol (MCP) transport from protocol version 2024-11-05, where SSE stands for Server-Sent Events. It has been deprecated since protocol version `2025-03-26`, and the feature lifecycle policy (SEP-2596) classifies it as Deprecated. As of revision 2026-07-28, it is eligible for removal in a future revision. New implementations SHOULD NOT adopt HTTP+SSE, and existing implementations SHOULD migrate to Streamable HTTP.